Some calls in a crossword-clue generator set their own request options, and a hook registered as middleware on the Anthropic PHP SDK client needs to see the settings that apply to the call in progress. The SDK hands every middleware a third argument: the request's `Anthropic\RequestOptions`, which merges the client's options with the call's options. Declaring an optional parameter gives access to options such as `fallbackState`:

```php
use Anthropic\RequestOptions;

$hook = function (RequestInterface $request, \Closure $next, ?RequestOptions $options = null): ResponseInterface {
    // Read from $options; do not change it.
    return $next($request);
};
```

Two warnings apply. The object is shared by every middleware and every retry of the request, so treat it as read-only. And because the SDK fills the third parameter on every call, a callable that already uses that position for something else has to be rewritten.